**Account tracking in Claude Cowork**

Account tracking is a Sales use case for Claude Cowork. Cowork takes four kinds of evidence about a customer account: product usage data, support tickets, NPS (Net Promoter Score) survey responses, and the success plan that records the goals agreed with the customer. It weighs them together and writes an account health summary. The summary rates the account green, yellow or red and names two actions to take this week.

A ready-made starting point for this work is the Sales plugin, a bundle of skills for account research, call prep, pipeline review and account health. A skill is named with a leading slash, and the plugin's customer success skills arrive already structured to weigh usage, tickets and sentiment into one call. Two of them show the range:

| Skill | What it works from | What it produces |
|---|---|---|
| `/pipeline-review` | Usage, tickets, NPS and the success plan | A score of the account's health |
| `/call-summary` | A folder of call transcripts | Themes, with counts and quotes |

For the health rating itself, `/pipeline-review` is the matching skill, because its four inputs are the same four that account tracking weighs. The `/call-summary` skill answers a different question, namely which themes recur across a set of calls.

Account tracking does not depend on the plugin. In some organizations an admin manages plugins, and the Sales plugin may not be available yet. In that case, skip the plugin step and write a plain prompt in Cowork that names the four sources and asks for the rating, the reason and the two actions. That prompt works without the plugin.